The Messages API can be traced with OpenTelemetry wherever Claude supports tracing, and with any model. A trace is the complete record of one request, built from spans that each cover a step. The supported platforms are:

- Claude API
- Amazon Bedrock
- Amazon Bedrock (bedrock-runtime)
- Claude Platform on AWS
- Claude Models on Google Cloud (Anthropic managed)
- Claude Models on Google Cloud (Google managed)
- Microsoft Foundry

This breadth is specific to the Messages API, since Managed Agents tracing is listed on just three of the seven.